A junior lawyer has two items on Monday's list. A regulator has published new guidance, and separately a manager says the team's habits no longer match the AI policy. She assumes that one tool covers both.

The `ai-governance-legal` plugin in Anthropic's claude-for-legal repository splits them, offering what its README calls "Different tools for different directions of change." Change arriving from outside goes to the gap check, `reg-gap-analysis`, which handles incoming regulations by comparing them with current policy and practice and producing a remediation plan. Change arising inside goes to `policy-monitor`, which handles internal practice drift and drafts AI policy language updates.

```
/ai-governance-legal:reg-gap-analysis [regulation]
/ai-governance-legal:policy-monitor
```

She runs the first command for the new guidance and the second for the manager's concern.